Seeing the identity that Idira Secure Workload Access hands a workload requires standing where the workload stands, and keeping the token off web-based decoders, since a JWT-SVID (SPIFFE identity token) is a live credential. While troubleshooting Workload Identity Federation for the Claude API on a VM or bare-metal host, decode it under the same user account that the workload runs as. For a Kubernetes pod, enter the application container with `kubectl exec` and decode it there.